A build engineer, Sofia, keeps her CI servers in `ci-servers.json` and passes it to the MCP Inspector CLI with `--config`. When she tries to add a new server to that file using the same flag, the command is refused, and she suspects a typo.

There is no typo. The MCP Inspector CLI's `servers/add`, `servers/edit`, and `servers/remove` methods write only the writable catalog, and they refuse `--config`. The writable catalog is the one named with `--catalog`, the one in the `MCP_CATALOG_PATH` environment variable, or the default catalog. To save her entry, she points at a catalog instead:

```bash
mcp-inspector --cli node build/index.js --catalog ~/.mcp-inspector/mcp.json --method servers/add --server my-server
```

`--config` still works for selecting a server to connect to, for example with `--method tools/list`. It just cannot be the destination of these three write methods.